# Code review: a Python handler for computer use calls

This handler serves a Claude Messages API agent that uses `claude-opus-5-6` with the `computer_toolset_20260801` toolset. `blocks` is the response's list of `tool_use` blocks as dictionaries, all computer actions here. `HANDLERS` is the application's own table of functions that act on its virtual machine and return result content.

```python
block = blocks[0]
content = HANDLERS[block["name"]](block["input"])
```

**Only one block is read.** A response may hold a batch action, meaning several actions planned together. Any block left without a result makes the next request fail with `invalid_request_error`. Iterate over all of them.

**The lookup key is incomplete.** Dispatch on `name` together with `toolset_name`, then perform the action with the block's `input`.

**Failures are unhandled.** Blocks run sequentially in `content` order and execution ends at the first failure, since later steps usually rely on earlier ones. A `type` sends text to whatever the click before it focused.

Suggested rewrite:

```python
HALT = "Not executed: an earlier computer action in this turn failed."
results, failed = [], False

for block in blocks:
    result = {
        "type": "tool_result",
        "tool_use_id": block["id"],
        "toolset_name": block["toolset_name"],
    }
    if failed:
        result.update(is_error=True, content=HALT)
    else:
        try:
            handler = HANDLERS[(block["toolset_name"], block["name"])]
            result["content"] = handler(block["input"])
        except Exception as exc:
            failed = True
            result.update(is_error=True, content=f"Action failed: {exc}")
    results.append(result)
```

Successful actions now keep their normal results, the failed one describes the problem, and each later one carries the halt text, which must match exactly and is not shared with the browser use tool. From these results, `claude-opus-5-6` can tell what worked, what broke and what was skipped, and it replans on its next turn.